"It's showing me the old version, get the latest," a commuter types into a transit assistant that reads an operator's disruption page. The developer wants the next fetch to retrieve the page as it stands now.

The Claude Messages API web fetch tool has an optional boolean, `use_cache`, that sets whether cached content is used. It is available on `web_fetch_20260309` and `web_fetch_20260318`, but not on `web_fetch_20260209`. Setting it to `false` bypasses the cache and fetches fresh content:

```json
{
  "type": "web_fetch_20260309",
  "name": "web_fetch",
  "use_cache": false
}
```

The value should be `false` in only two situations: when the user explicitly requests fresh content, or when the tool is fetching rapidly changing sources. The commuter's request meets both. A feature of the same app that reads a rarely edited fare-rules page meets neither, so it should not set `use_cache` to `false`.